# Finding and responding to compliance review cases in Python

Responding to a compliance review case is a POST to /v1/compliance/review/cases/{case_id}/respond, and the reply is a `BetaComplianceReviewCase`. A single case is read with GET /v1/compliance/review/cases/{case_id}, which yields that same type, and cases are listed with GET /v1/compliance/review/cases, which yields a `SyncPageCursor[BetaComplianceReviewCase]`. The Anthropic Python SDK offers these three operations in beta as `respond(case_id, **params)`, `retrieve(case_id)` and `list(**params)` on `client.beta.compliance.review.cases`.

```python
cases = client.beta.compliance.review.cases   # client is the SDK client
cases.list(**list_params)                     # SyncPageCursor[BetaComplianceReviewCase]
cases.retrieve(case_id)                       # BetaComplianceReviewCase
cases.respond(case_id, **respond_params)      # BetaComplianceReviewCase
```